Claude's monthly recap is located at Settings > Wellbeing > Reflect on the web. That path applies to the new Settings layout. The recap shows how a user works with Claude each month, and besides the web it can be opened in the Claude iPhone and Android apps. It requires a Free, Pro, Max, or Ultra plan with memory turned on.